Long-context pricing on the Claude API is the same as standard pricing, apart from one model. For Claude Haiku 5.5, prompts over 100,000 tokens cost more. On the other Claude models, a lengthy prompt that takes up much of the context window is billed at standard rates. Price is one of two things worth checking before sending a long request, and request size is the other.